Getting verified business-to-business data, contact data and company data without leaving a Claude chat is the stated reason to connect the Lusha plugin. That claim comes from the plugin's own page in the Claude marketplace, which presents the connection as a way to reach the records of Lusha, a B2B database and sales intelligence platform, from within the conversation itself.